The NIH-FDA clinical trial protocol template, included with the clinical-trial-protocol skill in Anthropic's anthropics/healthcare repository, makes two outside references in Section 6.3 on randomization and blinding. If adaptive randomization or another method of covariate balancing/minimization is employed, Section 6.3 should carry a cross link to the methods of analysis in Section 9, Statistical Considerations. For design techniques to avoid bias, it directs writers to the International Conference on Harmonisation (ICH) Guidance for Industry E9 Statistical Principles for Clinical Trials.